## `urlPolicy(ctx, url)`

`urlPolicy` is an option of the beta browser toolset (`browser_toolset_20260801`) in the Anthropic TypeScript SDK. It checks the address of each `navigate` call: returning nothing allows the call, and throwing `ToolError` refuses it. If the option is unset, `navigate` is not checked at all. The `url` argument is the string exactly as the model wrote it, with no trimming, no normalization and no scheme added. The words `back`, `forward` and `reload` are never put to the policy.

```ts
import { ToolError, type BetaURLPolicy } from '@anthropic-ai/sdk/helpers/beta/toolsets';

const urlPolicy: BetaURLPolicy = (_ctx, url) => {
  if (url !== 'https://example.com') throw new ToolError('blocked: address not allowed');
};
```